**Someone told me Quantium halved the time it took to build a training course with AI. Is that true, and did quality suffer?**

It's true, according to Anthropic's case study on Quantium's use of Claude. While developing a new leadership program, the team at the data analytics and AI consultancy used AI to help plan the curriculum and create the content. Development time fell from 64 days to 32 days, exactly half. On quality, the case study reports that the program still maintained high quality standards. It offers this program as its example of Claude making the creation of training materials much faster at Quantium.